**More MCP servers in claude-automation-recommender**

The `claude-automation-recommender` skill (claude-code-setup plugin, anthropics/claude-plugins-official) maps seven team and infrastructure signals to MCP servers:

- GitHub repository: **GitHub MCP**, for issues, PRs and actions
- Linear used for issues: **Linear MCP**, for issue management
- AWS infrastructure: **AWS MCP**, for cloud resource management
- Slack workspace: **Slack MCP**, for team notifications
- Memory or context persistence: **Memory MCP**, for cross-session memory
- Sentry error tracking: **Sentry MCP**, for error investigation
- Docker containers: **Docker MCP**, for container management